**My assertion callback needs the team name stored on each session. Can self-hosted Claude Managed Agents pass it along, and can I trust it?**

It can pass the value, but verify it yourself. With `inference.provider: gateway` and the `oauth_exchange` credential supplier, `inference.credentials.assertion.forward_metadata` names the session metadata keys whose values the server sends to the callback. The callback is the HTTP endpoint that returns a signed assertion. The values arrive as `session.metadata` in the request body, so name your team key in the setting and read it there.

Those values are whatever the API caller wrote. Check a forwarded team name against your own records before you act on it. The setting has no default, and its environment variable is `CMA_INFERENCE__CREDENTIALS__ASSERTION__FORWARD_METADATA`.